**How do I get a chart out of the Claude chat? I thought screenshotting was the only way, and my collaborators want to click around in it.**

A screenshot isn't necessary. Hover over the inline visual that Claude created in the Claude app and options appear. One copies the visual as an image, which is the right pick for slides. The other is Save as Artifact, which is the choice when you want something interactive to share with collaborators. Since your colleagues want to explore the chart themselves, use Save as Artifact. If you also have a deck to prepare, say a correlation matrix for a committee presentation, copy the image for that.